Not all of an app's Claude traffic can move onto customers' access tokens. Take a request that uses billable code execution: under Claude Platform Linked billing (beta) it can't bill a customer. A call that the app funds itself doesn't belong on a customer's token either, and neither does a call outside `/v1/messages`, `/v1/chat/completions`, `/v1/messages/count_tokens` and the Models endpoints. Send each of these as your operator service account.